An office manager's company has moved to a new building, and the street address on file for emergency calls from its Zoom phones is now wrong. The developer who supports her needs to find the old record and correct it.

The Zoom Phone API reference in the partner-built Zoom plugin (`skills/rest-api/references/phone.md` in the GitHub repository anthropics/knowledge-work-plugins) lists five operations under its Emergency Addresses tag:

```
GET    /phone/emergency_addresses                        listEmergencyAddresses
POST   /phone/emergency_addresses                        addEmergencyAddress
GET    /phone/emergency_addresses/{emergencyAddressId}   getEmergencyAddress
PATCH  /phone/emergency_addresses/{emergencyAddressId}   updateEmergencyAddress
DELETE /phone/emergency_addresses/{emergencyAddressId}   deleteEmergencyAddress
```

The names on the right are operation IDs. The developer lists the addresses with `listEmergencyAddresses`, then changes the outdated one with `updateEmergencyAddress`. If he prefers a fresh record, he can add one with POST and delete the old one. All paths are relative to the base URL `https://api.zoom.us/v2`.